Unfinished JSON, shuffled fields and parse exceptions are three things a reader of Claude Opus 5.6 structured outputs has to withstand. Ordering is not fixed for optional fields or for any field of a strict tool's input, which makes access by key the right approach. In TypeScript and Python, a JSON error can be raised by `client.messages.parse()` and should be caught. Incomplete JSON can sit in an earlier block of the response, so the place to find the output is the last `text` block.